`ZoomVideoSdkProvider` is the component that wraps a React Native app using the Zoom Video SDK. The setup guide in the Zoom plugin, a partner-built plugin in Anthropic's knowledge-work-plugins repository, passes it a `config` object with three fields: `domain`, `enableLog` and `appGroupId`. The last of these is an iOS app group, supplied if needed.

```tsx
<ZoomVideoSdkProvider
  config={{
    domain: 'zoom.us',
    enableLog: true,
    appGroupId: '<ios-app-group-if-needed>',
  }}
>
  <App />
</ZoomVideoSdkProvider>
```